# Case study: one managed MCP server, three Claude Desktop devices

An administrator turns on **Auto-connect with your identity provider** (`oauth.enterpriseManaged`) for a managed MCP server, a server that the organization configures for its Claude Desktop users. The **OAuth** setting is **Bring your own client**, which sign-in without a click requires. Three users then report that nothing changed, each for a different reason.

**The first device runs a version older than 20.10192.0.** No-click sign-in begins with that version. Older versions ignore `oauth.enterpriseManaged`, and they ignore the Windows-account key `oauth.autoConnect` too. This user signs in with a click until the app is updated.

**The second device is on 20.10192.0 or later, but older than 20.24353.0.** Its user signed in to the server by hand before the switch was turned on, and is still connected under that sign-in. This is expected, because these versions keep the user's own sign-in while it lasts. To change over, the user opens the server's page, clicks **Disconnect**, and then clicks **Connect**. The identity provider is asked first. The browser opens only if the provider's sign-in doesn't work.

**The third device is also on 20.10192.0 or later.** Its user never connected, and the automatic sign-in didn't work. The administrator reads `main.log`, where a failure under either switch is recorded as one of these two messages:

```text
auto-connect: not connected
auto-connect: left for Connect
```

The cause appears under `why`. The user isn't blocked while the administrator investigates, because the ordinary click to sign in remains available, the same as for a server with no auto-connect switch.